The native application, also called a "public" application, is what an administrator registers in the identity provider so that developers can log in to a self-hosted Claude Managed Agents server from a terminal. It has three properties:

* It has no client secret.
* It uses the authorization code grant with PKCE.
* Its redirect URI is `http://127.0.0.1/callback`.

Some identity providers need a different redirect URI. Microsoft Entra ID is one of them, as is any provider that requires the port in the URI.